Aoife maintains a lecture-captioning service and worries that a second start notice for the same class would make her server join one Zoom stream twice.

The manual RTMS WebSocket example in the Zoom plugin for Claude (`anthropics/knowledge-work-plugins`) guards against that. When an RTMS started webhook event arrives, it passes `payload.object` to `handleRTMSStarted`, which reads `rtms_stream_id` and `server_urls`. If the stream ID is already in the `activeSessions` map, the event is ignored. Otherwise the session is recorded and the signaling WebSocket, the control connection, is opened at `server_urls`.

```javascript
function handleRTMSStarted(payload) {
  const { rtms_stream_id, server_urls } = payload;
  const idValue = payload.meeting_uuid || payload.session_id;

  if (activeSessions.has(rtms_stream_id)) {
    console.log('Already connected to this stream, ignoring');
    return;
  }

  activeSessions.set(rtms_stream_id, {
    idValue: idValue,
    startTime: Date.now()
  });

  connectToSignaling(idValue, rtms_stream_id, server_urls);
}
```

With this check, Aoife's repeated notice produces a log line and no new connection.